One company ships two chat products on Claude Fable 5.2: an engineering calculation helper and a casual gift-idea bot. A developer wants to paste the same two sentences into both system prompts, telling the model to consider prior answers settled and think only about the newest message. These are the "treat that answer as done" lines from the Prompting Claude Opus 5.5 guide.

The decision differs per product. Wherever the model should keep re-examining what it said earlier, the lines stay out, which rules them out for the calculation helper. In Anthropic's testing at `high` effort, they made Claude Fable 5.2 far less likely to point out errors in its earlier answers.

The gift bot may not need that re-examination, but adoption there still depends on a test. The developer should first check whether Claude Fable 5.2 continues to call out its own mistakes with the lines present.